An application sends Claude's thinking blocks from turn one back with the request for turn two, then swaps the tool list. Will Claude still be able to draw on that earlier reasoning? Not necessarily, since edits to tools, the system prompt or prior messages can invalidate later blocks. Claude Platform settles the question with a set of checks on the blocks returned from previous turns, and those checks are called preserved thinking.